A front-end contractor named Idris inherits a recipe site whose code calls Claude directly from the web page. The project has an August 2023 lockfile, and he wants to know from which release the library could tell that it was running in a visitor's web page rather than on a server.

The release he is looking for is 0.6.0 of the Anthropic TypeScript SDK (anthropic-sdk-typescript), dated 2023-08-12, which made the client detect browser usage. Detection and support were separate steps: client support for browser usage was added a year later, in version 0.27.0 on 2024-08-21. Idris should check the version in the lockfile against both numbers. A copy from 0.6.0 onward has the detection, and a project that is meant to run the client in a browser should be on 0.27.0 or later.